**Q: Max slice size for action-first matching in Common Room ROI attribution?**

About 150 actions, or 6 pages. That limit applies to path A, the action-first domain match in the roi-attribution skill of the partner-built Common Room plugin, which starts from rep actions and looks for accounts that opened opportunities.

Claude fetches the rows from `commonroom_query_analytics` with these settings:

```
metrics: ["actions"]
groupBy: ["action"]
limit: 25
```

The page size stays at 25 because larger pages exceed the response size, and Claude follows `cursor` to the end.

When a slice is bigger than that, the skill has Claude narrow it, to one rep, one segment, one month or sequence destinations only, and tell the user what was left out.